**Worked example: IT says no**

Suppose a plant using Anthropic's Claude for Manufacturing plugin asks Claude to connect its ERP, and the IT department declines to grant access of any kind. The plugin's custom-connector skill handles the case as follows.

1. **Claude keeps the work moving.** The skill regards refused access as common and calls for a named escalation path. Claude proposes Tier 7, the scheduled-export rung at the bottom of the skill's seven-tier ladder, since IT will schedule a report far more readily than it will hand out credentials.

2. **Claude writes the export specification.** It must be ready to pass to IT unchanged, with no follow-up call. That means exact fields with types and units, the format, the encoding, the naming convention, the landing path, the cadence, and the handling of late or corrected records.

3. **The specification is printed in the reply.** The skill requires documents to appear there in full, because one left only on disk has not been seen or checked. Claude may also save a Word or Excel copy, but not a `.txt` file.

4. **The decision is recorded.** Why Tier 7 was chosen, which rungs were ruled out, the call that checked each rung and what the plant loses by not sitting one rung higher all go into `connector-output/connection-plan.html`. This plan is the one document saved and named instead of printed, unless no file can be written. The reply leads with the recommendation, status, three questions and the manual/export/API comparison.

5. **Claude explains the failure mode now.** While the customer is still attentive, it states how the export breaks (silently, as the folder stops getting newer), how that is detected, and who fixes it.